**What a `"between_tools"` response contains**

`type: "between_tools"` is a thinking setting for Claude Sonnet 5.5 (`claude-sonnet-5-5`) in the Claude API. A response under it has no reasoning blocks, and any `thinking` block with text in it is a progress update, one of Claude's notes between tool calls. No beta is required. That differs from `display: "updates"`, which gives the same guarantee about text but needs the `thinking-display-updates-2026-08-18` beta.